A ferry operator's Python help bot asks Claude Sonnet 5.6 about sailings. Claude requests the timetable function, and the developer needs to hand the answer back without losing Claude's reasoning.

With the Anthropic Python SDK, build one `tool_result` per `tool_use` block, matched by `block.id`. Then repeat the request with the same `model`, `max_tokens`, `thinking` and `tools`. The history holds the original question, the untouched `response.content` with any `thinking` blocks, and the results.

```python
question = {"role": "user", "content": "When is the next ferry?"}
response = client.messages.create(
    model="claude-sonnet-5-6",
    max_tokens=16000,
    thinking={"type": "adaptive", "display": "summarized"},
    tools=[timetable_tool],
    messages=[question],
)

tool_results = [
    {"type": "tool_result", "tool_use_id": block.id, "content": "Next sailing: 14:20"}
    for block in response.content
    if block.type == "tool_use"
]

continuation = client.messages.create(
    model="claude-sonnet-5-6",
    max_tokens=16000,
    thinking={"type": "adaptive", "display": "summarized"},
    tools=[timetable_tool],
    messages=[
        question,
        {"role": "assistant", "content": response.content},
        {"role": "user", "content": tool_results},
    ],
)
```

Here `client` is `anthropic.Anthropic()` and `timetable_tool` is the bot's own tool definition.